**The second call of an upload never arrives**

The second call of an upload in Claude's experimental file transfers is the tool call that follows the file's delivery to storage and runs your MCP server's tool. If your storage receives the upload and your server receives no second call, check how the storage responded to the upload. Responses that cause trouble include a redirect, a response that came too late, and a response sent before storage had the whole file.